**A user's skill includes an Excel workbook and a compiled tool, and Claude Desktop accepted it. So the scan checked those too?**

No, it couldn't. With skill scanning on in Claude Desktop on third-party (3P), version 20.3155.0 or later saves a skill that contains compiled programs, Word, Excel, or PowerPoint files, databases, or archives such as `.tar.gz`. From version 20.10192.0, the same applies to an uploaded plugin. The scan can't open these files, so the model that runs it sees their names at most. Nobody has checked what the workbook or the compiled tool contains. Keep in mind that Claude can run a program among these files during a session, even though the scan never looked inside it.